Hana, a data analyst, keeps several values in one setting of her Claude Code plugin, written as `list: ["item1", "item2", "item3"]` in the YAML frontmatter (the block between `---` markers) of `.claude/plugin-name.local.md`. At first she only checked whether one value was present; now she must handle each in turn. The parsing reference in the plugin-settings skill of Anthropic's plugin-dev toolkit gives a method for each need, with the frontmatter held in `$FRONTMATTER`.

For simple checks, it extracts the field as text into `LIST` and tests for a substring with `[[ "$LIST" == *"item1"* ]]`. For proper list handling, it converts the list to a JSON array with yq, which must be installed (`brew install yq`), and iterates with jq:

```bash
LIST=$(echo "$FRONTMATTER" | yq -o json '.list' 2>/dev/null)

echo "$LIST" | jq -r '.[]' | while read -r item; do
  echo "Processing: $item"
done
```

Hana's new requirement calls for the second method.